**Q: Apart from the risk scores, are there habits or phrases that suggest my lab is fooling itself about a project? I'm asking about what Anthropic's bio-research plugin recommends watching for.**

The plugin's risk assessment skill lists three warning signs that concern behavior. The first is rationalizing why high-risk assumptions will "probably work out." The second is planning to "start with the easy stuff" while avoiding the tests of risk. The third is an inability to articulate clear go/no-go criteria, meaning the results that would tell you to proceed and the results that would tell you to pivot or stop. If your group can't say what outcome would end or redirect the work, that third sign applies.